`anthropic-version`, `anthropic-beta` and `anthropic-workspace-id` are the three optional headers accepted by `GET /v1/deployments`, the List Deployments endpoint of the Claude API's Managed Agents beta. `anthropic-version` is a string, `anthropic-beta` is an array of beta names, and `anthropic-workspace-id` is a string. The Claude Platform on AWS example sends all three, with these values:

```
anthropic-version: 2026-10-21
anthropic-beta: managed-agents-2026-04-01
anthropic-workspace-id: $ANTHROPIC_AWS_WORKSPACE_ID
```